A support engineer at a car-wash booking service has to reconstruct what happened in one long agent conversation. He has begun sketching his own loop for fetching the history page by page.

The Ruby SDK makes that loop unnecessary for Claude Managed Agents. A session records its activity as events, and the beta method `client.beta.sessions.events.list` polls them by session ID. Chaining `auto_paging_each` onto the result takes care of pagination and yields each event to the block in turn.

```ruby
client.beta.sessions.events.list(session.id).auto_paging_each do |event|
  puts "#{event.type}: #{event.id}"
end
```

Every output line shows an event's type and ID. If he later filters by type, `event.type` is a Symbol, so the comparison is with `:"agent.message"` and similar values. For following live events as they arrive, the SDK has a separate call, `client.beta.sessions.events.stream_events(session.id)`.